**`acme/*` can come to mean a different GitHub organization in Claude Tag**

The GitHub organization `acme` is renamed `acme-labs`, and another connected organization takes `acme`. If your saved list still reads `["acme/*"]` and you may add that entry, the update grants the new `acme` and removes `acme-labs`, which you left out. A single repository works similarly: once it's deleted or transferred and another repository reuses its name, sending that name grants the replacement. The Claude Tag API, a beta only for Claude Enterprise organizations, treats both as accepted former names in Update Bundle Repositories.